**What's the main security risk of letting Claude act in my browser?**

According to Anthropic, the chief risk is prompt injection. The company says that Claude in Chrome, its browser extension, carries the same risks as any AI agent that acts in a browser. In a prompt injection, malicious actors hide instructions in web content, such as a web page, an email, or a document. You may not be able to see those instructions at all, yet they can redirect Claude to take actions you never intended. Anthropic described this risk in its August 12, 2026 announcement of the Claude Cowork side panel and recommended starting on sites you trust.